**Change request to the network team: proxy settings for `POST /v1/files`**

*Requested by:* the group that operates our self-hosted Claude Managed Agents server.

*Background.* We are turning on the Files API, which is in preview on self-hosted servers and stays off until we provide a file store. It lets a client upload an image or a document once and then show it to an agent in any message by its ID. Uploads arrive as `POST /v1/files`, and they pass through the proxy that your team runs. They can be both large and slow, so the proxy has to tolerate them.

*Changes requested for this route.*

| Setting | Required value |
|---|---|
| Request body size | Allow 500 MB |
| Total request duration | Allow 50 minutes |
| Buffering | Off |
| Idle timeout | Longer than 10 minutes |

*Notes for whoever applies the change.*

The two time values are separate settings, so please check each one. The 50 minutes covers how long a whole upload request may run. The idle timeout covers how long a connection may stay quiet, and it has to exceed 10 minutes, which means that a value of exactly 10 minutes is too short.

Raising the size limit does not replace the buffering change. Even with 500 MB bodies permitted, buffering for this route should be turned off.

If more than one proxy carries uploads to the server, apply all four values to each of them.

*One failure that is not yours.* Upload requests must carry the `self-hosted-files-2026-12-09` beta in the `anthropic-beta` header. The server returns a `400` error when it is missing, so send those reports back to us.